**Q: Practice manager here. Can Claude tell me what work is slipping if we use Dext?**

The Dext connector for Claude has workflow features for this purpose. They track flows by status, by due date or by assignee. From that, Claude can show what is in progress, what is in review and what is at risk across the practice. You might ask about flows at risk across the firm, or narrow the question to one assignee or a due date. The connector, listed on the Claude marketplace for accounting and bookkeeping firms, is read-only and shows only the practices and clients your Dext permissions already cover.